**Conditions behind the stronger-model, lower-effort result**

The stronger-model, lower-effort result says that a more capable Claude model at reduced effort is frequently the cheapest configuration. Three conditions limit it. The measurements used list prices, the tasks were of ordinary size, and the outcome depends on the benchmark. Because of these limits, the model × effort staircase walk, a stepwise search over model tiers and effort levels, checks the pattern against the app's own eval and does not presume that it holds.